**Adding and listing an organization's external keys from Go**

External keys, represented in Go by the type `anthropic.ExternalKey`, are created and listed at /v1/organizations/external_keys. Posting to that path adds a key and gives back a pointer to it, which the Anthropic Go SDK (anthropic-sdk-go) does through `client.Organization.ExternalKeys.New`. Sending a GET there gives a `*pagination.PageCursor[anthropic.ExternalKey]`, and the method responsible for that request is `client.Organization.ExternalKeys.List`.

```go
// Signatures
client.Organization.ExternalKeys.New(ctx context.Context, body anthropic.OrganizationExternalKeyNewParams) (*anthropic.ExternalKey, error)
client.Organization.ExternalKeys.List(ctx context.Context, query anthropic.OrganizationExternalKeyListParams) (*pagination.PageCursor[anthropic.ExternalKey], error)
```